With a board meeting approaching, a financial controller has numbers to pull, a memo to draft and charts to prepare. He has always assumed that AI coding tools are meant for programmers and asks whether teams like his use them. At Pendo, a company that provides product analytics and AI tools, they do. Chief AI Officer Zain Lakhani said in Anthropic's customer Q&A with Pendo that the company's finance and people analytics teams use Claude Code for everyday work. He listed three kinds of task: querying financial data, building board memos and creating dashboards. Pendo supports this by distributing an in-house package of skills to employees, including finance skills and Excel skills, and by letting everyone code inside Claude Code through a virtual desktop.